Rolling a Claude apps gateway back below v2.1.296, or leaving one replica on such a version, can leave it unable to start if the managed policies use the newer settings key. Older gateways won't boot once they encounter it. To avoid that, finish upgrading all replicas first when adopting the key, and switch the blocks to `cli` ahead of any downgrade. The key that carries this version requirement on the gateway server is `code`, which holds a policy's Claude Code settings.